**I've done vendor reviews for years, so let me check my reading: Claude being "inside Salesforce's trust boundary" means the traffic stays in cloud networks that Salesforce manages, correct?**

Correct. Inside Salesforce's trust boundary, Claude traffic stays within Salesforce-managed virtual private clouds under Salesforce's existing security controls. According to Anthropic's Salesforce case study, originally published Oct 26 2026, this arrangement is what lets regulated customers in financial services, healthcare, and life sciences run agents on Claude. Salesforce named Claude the first model fully contained inside that boundary in October 2025, when it also named Claude a preferred model for Agentforce 360.